`ChannelMessage.Read.All` is a read permission for the Claude Desktop Microsoft 365 connector in Claude for Government. It lets Claude search messages in the member's Teams chats and channels and, on Claude Desktop 1.49585.0 or later, read channel messages. Without it, `Chat.Read` still lets Claude list and read the member's chats. The permission always requires **Grant admin consent** in Microsoft Entra, and sign-in fails for every member if it is requested before that step is complete.